Before retiring an old add-on, Fatima, an operations lead at a translation agency, wants to know where it has been passed around. Her first idea was to ask in the company chat and wait for replies. A developer on her team suggests reading the answer from their Rust admin script.

For an organization plugin, the Anthropic Rust SDK exposes plugin shares at `client.organization().plugins().shares()`. This resource has a single method, `list(ShareListParams)`. It calls `GET /v1/organizations/plugins/{plugin_id}/shares`, and awaiting it returns `Page<PluginShare>`.

```rust
// params: ShareListParams; awaiting yields Page<PluginShare>
client.organization().plugins().shares().list(params).await
```

The path contains `{plugin_id}`, so each call covers one plugin. Since `list` is the only method, the script can report the plugin's shares to Fatima but cannot add or remove a share through this resource.